At home, on a Free plan, nurse educator Amara browses a list of ready-made packages for Claude. At work, on her employer's Team plan, the same page shows a different selection, and one she liked is missing.

These packages are plugins, and the page is claude.ai/customize/plugins. The plugins listed there come from three places: Anthropic's default marketplaces, the directory, and any that the user's organization provides. A marketplace is a Git repository that contains plugins.

The directory's plugins appear on Free, Pro, Max, Ultra, Team, and Enterprise plans. On Team and Enterprise plans, though, an Owner chooses which Anthropic sources the organization includes, so members see the directory only if their organization keeps it. If Amara's missing plugin came from the directory, her organization's Owner is the person who decides whether that source appears.